# Code Review: A TypeScript Agent Definition with Two Skills

This review covers a pull request that creates a Claude Managed Agents agent (beta `managed-agents-2026-04-01`) with the TypeScript SDK. Skills are on-demand packages of expertise that the agent uses when they are relevant to a task.

```ts
const agent = await client.beta.agents.create(
  {
    name: "Financial Agent",
    model: "claude-opus-5-6",
    system: "You are a financial analysis agent.",
    skills: [
      { type: "anthropic", skill_id: "xlsx" },
      { type: "custom", skill_id: "skill_abc123", version: "latest" },
    ],
  }
);
```

**Placement: approved.** The author asked whether `skills` should move to the code that creates the session. It should stay where it is. Attached skills belong to the agent definition, so `client.beta.agents.create()` is the right call to carry them.

**First entry: approved.** `type: "anthropic"` marks one of Anthropic's pre-built document skills, and those are identified by name. Here `"xlsx"` covers Excel work. If the agent later needs Word, PowerPoint or PDF tasks, add entries with `"docx"`, `"pptx"` or `"pdf"`.

**Second entry: approved, with one check.** For `type: "custom"`, `skill_id` is an identifier from the Skills API and not a display name. Confirm that `"skill_abc123"` gets replaced by the ID of the team's own skill.

**Correction to the pull request description.** The author wrote that `version` appears only on the second entry "because only custom skills have versions." That is mistaken. Both kinds accept `version`, set to `"latest"` or to a specific version number, and both may leave it out. Omission means `"latest"`, so the code is valid as written and only the description needs fixing.